A developer is writing a tabletop role-playing companion in Rust, where a single campaign with Claude runs for hundreds of turns. She wants to try compaction, a context-management option of the Claude API, but she can't find it on the request type she has been importing from `anthropic::types::messages`.

In the Rust SDK (the `anthropic` crate, itself in beta), compaction is a beta feature. Requests go through `client.beta().messages()`, and the `MessageCreateParams` must come from `anthropic::types::beta::messages`, where it has the same name without a `Beta` prefix. The request also needs the beta header `compact-2026-01-12`. Setting a beta field doesn't add its header, so she has to add it herself:

```rust
use anthropic::types::beta::messages::{BetaMessageParam, MessageCreateParams};

let params = MessageCreateParams::new("claude-opus-5-6", [BetaMessageParam::user("Hello")], 16000)
    .add_beta("compact-2026-01-12");
```

The header is one half of the setup. The other is a `context_management` setting holding a `BetaCompact20260112Edit`.